**The `ctrl+x d` shortcut in Claude Code**

`ctrl+x d` is a Claude Code keyboard shortcut that does two things in one step: it denies a blocked site or command, and it goes on to the next prompt. Claude Code 2.1.353 added it on December 18, 2026. It works for both kinds of blocked item, a site as well as a command.